Pattern 58 in the math-olympiad plugin's verifier_patterns.md, "Quantifier direction on domain size", explains how shrinking a domain D changes a statement's strength. "∀ S ∈ D, φ(S)" over a smaller D is weaker: there are fewer obligations, because shrinking under ∀ drops requirements. "∃ S ∈ D, φ(S)" over a smaller D is stronger: there are fewer candidates, because shrinking under ∃ drops witnesses. Backwards strength claims swap these two cases.